**Routing read, update and delete actions in a Zoom Team Chat task bot**

One string can tell a bot both which operation to run and which task it concerns. Zoom's example checks how `actionItem.value` begins, then takes index 2 after splitting on underscores:

```javascript
const taskId = actionItem.value.split('_')[2];
```

Fetching a task with `db.getTask(taskId)` follows from the prefix `view_task`. Marking it done with `db.updateTaskStatus(taskId, 'completed')` follows from `complete_task`, and removing it with `db.deleteTask(taskId)` follows from `delete_task`. The Zoom plugin's Team Chat samples reference shows each check under the `interactive_message_actions` event in the CRUD (create, read, update, delete) pattern of task-manager-sample.